Admin and developer roles carry different rights over MCP tunnels, the Claude Platform research preview feature that routes traffic to MCP servers in a private network. An organization's admin role covers archiving a tunnel, along with creating tunnels, rotating the tunnel token, and managing certificates. The developer role is view-only: it can see the **MCP tunnels** page and tunnel details in the Claude Console but cannot change them, so it cannot archive.